An interactive chart, a calculator, a dashboard, a comparison or some other HTML block can be added to an ActVox page from Claude. The ActVox plugin handles such a request by building a single interactive_html block that is self-contained, and by checking that it renders. The skill in the plugin responsible for this work is actvox-html-page.